AI Fluency for Scientists (beta) on Claude Academy has learners build three things. The first is a workspace where Claude already knows their research, so they stop explaining it. The second is an agent that finds the new papers in their field and reports to them every week. The third is a five-task benchmark that shows whether a new model is better at their work.